Which requests fall under the 30-day retention limit, the lack of zero data retention eligibility, and the lack of HIPAA eligibility that come with programmatic tool calling? Programmatic tool calling means Claude runs code in a container and calls your tools from there, so look for the Messages API paired with the tool that supplies the container. On Claude Platform, the endpoint named for these terms is `/v1/messages` when it is used with the `code_execution` tool.